`stop_reason` should be checked on every turn of the Claude TypeScript SDK's streaming beta tool runner, after `messageStream.finalMessage()` resolves. If the turn carries a tool call, stop on any value other than `tool_use` or `pause_turn`. A truncated tool input can still pass schema validation, and `@anthropic-ai/sdk` releases before 0.121.0 run that turn's tools anyway.

```typescript
// inside: for await (const messageStream of runner)
const message = await messageStream.finalMessage();
const hasToolUse = message.content.some((b) => b.type === "tool_use");
if (hasToolUse && message.stop_reason !== "tool_use" && message.stop_reason !== "pause_turn") {
  throw new Error(`tool input cut off by ${message.stop_reason}`);
}
```